Marek sells refurbished bicycles online and has connected his Cloudinary account to Claude through the Cloudinary plugin. He has a new photo of himself beside a road bike and faces an empty message box, unsure how technical his wording has to be.

Ordinary sentences are enough, because the plugin works through natural conversation. Its listing on claude.com gives example requests, and three of them suit his day:

- "Upload this image to my Cloudinary account"
- "Generate a transformation URL that crops to 400x300 with face detection and auto quality"
- "Analyze this product photo and suggest optimizations"

The first stores a picture in his account. The second asks for a URL with a stated crop size, the kind of delivery URL that the plugin's transformations skill builds and validates. The third asks Claude to look at a product photo and propose optimizations.